If you want to self-host Claude Managed Agents (beta) workers without exposing any endpoint to Anthropic, pick the pattern that uses only outbound HTTPS requests. In it, a process stays running and keeps polling the queue for work to claim. This pattern is called always-on, and it needs no inbound webhook endpoint.